**Q: Does Blast Radius check the live remote when it shows which commits a force push would drop? I figured it must.**

It doesn't. Blast Radius, the Claude Code mod that holds risky commands such as `git push --force`, builds that list from your last fetch of the remote branch. The list shows the commits on the remote branch that your HEAD doesn't have, which the push would drop, as of that fetch.

Without a fetch of the branch, the mod can't list the dropped commits, and it says so. When the push names no remote, Blast Radius assumes the remote is `origin`.